**Okay, my AWS credentials are working in the pipeline. What command actually runs Claude Code in the Bedrock job, and what happens if I don't pass a task?**

The `script` of the Amazon Bedrock example job for Claude Code GitLab CI/CD (beta) has two commands:

```yaml
script:
  - /bin/gitlab-mcp-server || true
  - >
    claude
    -p "Task: ${AI_FLOW_INPUT:-'Implement the requested changes and open an MR'}"
    --permission-mode acceptEdits
    --allowedTools "Bash Read Edit Write mcp__gitlab"
    --debug
```

The first starts a GitLab MCP server if your setup provides one. The second runs `claude` with the task from `AI_FLOW_INPUT`. When that variable is unset or empty, the prompt falls back to "Implement the requested changes and open an MR". The flags set the `acceptEdits` permission mode, allow five tool entries, and enable debug output.